A developer who wants every pending change checked for security problems while working in Claude Code can do it with one command. The review it performs is comprehensive and covers all pending changes, as the anthropics/claude-code-security-review README puts it. The command comes with Claude Code by default, and it is invoked by simply running `/security-review`.